**I assumed every model needs `supports1m` to get the million-token window. Should I add it to `us.anthropic.claude-opus-5`?**

You don't need to. In Claude Desktop on third-party (3P), a chat, task, or Code session assumes a context window based on the model ID. When the ID is recognized as a model with a native 1M context window, as `us.anthropic.claude-opus-5` is, its `inferenceModels` entry needs neither `supports1m` (which adds a 1M picker entry) nor `prefer1m` (which shows one entry that uses 1M). Setting them doesn't change the assumed window, so a plain string is enough:

```json
{
  "inferenceModels": ["us.anthropic.claude-opus-5"]
}
```

Claude Desktop versions earlier than 2.19675.0 have separate guidance for the window that a session assumes on an LLM gateway.